The network administrator at a university lab maintains the server that collects the lab's traces. His access logs show requests arriving at a path ending in `/v1/traces`, yet the address in the lab's Terraform output has no such ending.

The difference is expected. In `anthropic_beta_telemetry_destination`, the data source that the public-beta Anthropic Terraform provider offers for reading an OpenTelemetry destination, `endpoint_url` is the base URL of the OTLP/HTTP endpoint, exactly as it was registered. On delivery, the API appends the path for the kind of signal it is sending, such as `/v1/traces`.

One setting overrides this. If `traces.endpoint_url` is set, it holds the full URL that the API posts traces to, and nothing is appended to the base URL for them. To find where traces really go, he checks `traces.endpoint_url` first and looks at `endpoint_url` only when that value is `null`.